# Choosing the Right Control for Claude Code Transcripts

Claude Code saves each session, a conversation tied to a project directory, to a local transcript file. Several controls change that behavior, and they differ in what they affect and where they are set.

**The files should live somewhere other than `~/.claude`.** Set the `CLAUDE_CONFIG_DIR` environment variable. It moves Claude Code's storage, transcripts included, to another location.

**One non-interactive run needs no transcript.** Add the `--no-session-persistence` flag to `claude -p`. It suppresses transcript writes for that run alone.

```bash
claude -p --no-session-persistence "list the TODO comments in this project"
```

**No session should write a transcript.** Use the `CLAUDE_CODE_SKIP_PROMPT_HISTORY` environment variable. Its reach is wider than the flag's, since it covers interactive sessions, `-p` sessions, and Agent SDK sessions.

**The transcript is wanted, but its size needs a bound.** The `CLAUDE_CODE_TRANSCRIPT_LOCAL_GC` environment variable limits how large the file grows for a `-p` session or an Agent SDK session.

**Old transcripts from Claude Desktop's Code tab should expire.** Set `desktopSessionCleanupPeriodDays`, which gives those transcripts an age limit. It goes in user settings or managed settings.

| Need | Control | Kind |
| - | - | - |
| New storage location | `CLAUDE_CONFIG_DIR` | Environment variable |
| No writes, one `-p` run | `--no-session-persistence` | CLI flag |
| No writes in interactive, `-p`, and Agent SDK sessions | `CLAUDE_CODE_SKIP_PROMPT_HISTORY` | Environment variable |
| Size limit, `-p` or Agent SDK | `CLAUDE_CODE_TRANSCRIPT_LOCAL_GC` | Environment variable |
| Age limit, Desktop Code tab | `desktopSessionCleanupPeriodDays` | User or managed settings |